**What data does the knowledge-wiki example run on? Real filings or made up?**

Mostly real. The worked example in the knowledge-wiki quickstart (anthropics/claude-quickstarts) is a real, completed take-private deal built from public SEC filings. Those filings are not included in the repository; they are fetched live from EDGAR. Two small files, both marked as synthetic, stand in for internal documents. One of them gives an EBITDA estimate on a different basis from the figure the company reported, which lets you watch the wiki keep the two numbers apart.